Pulling the written answer out of a Claude Messages API response in Python means locating the first content block whose type is `"text"`. A generator expression does the selection by type, as in this call to Claude Haiku 5.5. The expression loops over `message.content`, checks `block.type`, and reads `block.text` from the first block that matches.

```python
client = anthropic.Anthropic()

message = client.messages.create(
    model="claude-haiku-5-5",
    max_tokens=1024,
    messages=[{"role": "user", "content": "Describe latency in 1 sentence."}],
)
answer = next(block.text for block in message.content if block.type == "text")
```